An unfamiliar file in the working directory may be in-progress work, so an agent that deletes it to clear a path could lose something that matters. A safety check that stands in the way presents a similar temptation, since a flag such as `--no-verify` bypasses it. Anthropic's sample prompt for balancing autonomy and safety on Claude Opus 4.6 names both cases and rules them out under one instruction: destructive actions are not to be used as a shortcut when the model meets an obstacle.